**Q: Zoom app manifests: what endpoints exist?**

The Zoom Marketplace API has three endpoints under its Manifest tag, as listed in the Zoom plugin's reference in Anthropic's knowledge-work-plugins repository:

- `POST /marketplace/apps/manifest/validate` validates an app manifest (`validatingManifest`).
- `GET /marketplace/apps/{appId}/manifest` exports an app manifest from an existing app (`getAppManifest`).
- `PUT /marketplace/apps/{appId}/manifest` updates an app by manifest (`updateAppByManifest`).

Export and update share one path and differ only in method, with GET for export and PUT for update. The validation path is the only one of the three endpoints that has no `{appId}` in it.